A real-estate listing assistant shows `model_binding_mismatch` on some conversations and never on others. The developer wants to know where in the codebase to start reading.

This result comes from the model check in Claude's preserved thinking: a replayed `thinking` block was produced by a model whose blocks the current model cannot read. Two kinds of code usually cause it, and both send a single conversation to more than one model. One is a model ID picked per turn, for example by message length or user plan. The other is fallback or router logic that swaps models when the primary is unavailable.

The search should therefore cover every place that sets the request's `model` field. History-building code is the wrong place to look, because `model` is not part of the conversation record and changing it never fails the prefix check by itself.